While testing a multiple-choice driving-theory helper built on the Claude API, a developer notices that the correct option is usually the longest and often sits in position C. She wonders whether the helper's strong score means anything.

These are annotation artifacts: surface patterns such as question length, keywords or option order that let a trivial baseline score well without solving the task. An eval audit tests for them by scoring such a baseline. A no-op baseline does no real work, and a majority-class baseline always returns the most common label.

For the driving quiz, she scores a script that always answers C and compares the result with chance. If a no-op or majority-class baseline lands well above chance, the eval is partly measuring the artifact, and the helper's score has to be read with that in mind.